**I've set up several Claude plugins and like to know what each one exposes before adding it. Which tools does Claude actually get from Health Data Avatar?**

Two of them. Health Data Avatar (HDA), the Claude marketplace plugin that connects Claude to a user's longitudinal health history, lists these under its Tools heading:

- `get_files_manifest`
- `get_file_transcript`

The first name uses the plural `files` and the second uses the singular `file`, a detail that is easy to mistype. Those two tools make up the full set shown on the marketplace page for HDA.